Seventeen separate tools stand behind Claude's ability to work on a desktop, where it views screenshots and acts with the mouse and keyboard. This lets an agent use applications that have no programmatic interface. Developers can run these tools from the Python or TypeScript SDK with a toolset class that is in beta on select models, and they provide the desktop themselves. The 17 tools together form the computer use tool on Claude Platform.